**How do I free up seats in Claude Enterprise?**

*I always thought a seat was counted only once a person logged in. We have thirty invites nobody answered. Would clearing them give anything back?*

It would, if your plan draws members from a finite pool of purchased seats. On such a plan an invite takes a seat while it is still `pending`, before anyone accepts. Three things return a seat to the pool: withdrawing the invite, letting it expire, or removing the member later on. To reclaim seats without waiting, list invites with the Admin API's `GET /v1/organizations/invites` and withdraw the stale ones with `DELETE /v1/organizations/invites/{invite_id}`. Only `pending` invites can be withdrawn, and those that already read `expired` have given their seats back.